On Monday morning a sales enablement lead learns that a rival payroll vendor has launched a new product. The reps want to know what it means for their deals, and they also want a reference sheet for calls where that vendor comes up.

Both requests match the stated uses of the `competitive-brief` skill in the Marketing plugin of Anthropic's `knowledge-work-plugins` repository. Its description names three occasions: building sales battlecards, finding positioning gaps and messaging angles that competitors haven't claimed, and assessing the impact when a competitor makes a move. The launch falls under the third occasion and the reference sheet under the first. The skill supports these by researching the competitor and producing a positioning and messaging comparison with content gaps, opportunities and threats.